`export-issuer` produces the files that you publish on your web host for the agent token issuer in self-hosted Claude Managed Agents, and two agent identity settings must be given to it as well as to the server. One is `agent_identity.published_key_files`, whose extra public keys reach the web host only after you publish the `export-issuer` files again. The other is `agent_identity.jwks_uri`, the key set URL in the discovery document. It defaults to `<issuer>/.well-known/jwks.json`, and you set it only if the key set is hosted somewhere other than under the issuer URL.